Input such as a user message reaches a Claude Managed Agents session as an event. In Go, events are gathered into a slice of `anthropic.BetaManagedAgentsEventParamsUnion` values, even when there is just one, and that slice becomes the `Events` field of `anthropic.BetaSessionEventSendParams`. Delivery to the session identified by `session.ID` happens through the beta method `client.Beta.Sessions.Events.Send`.

```go
events := []anthropic.BetaManagedAgentsEventParamsUnion{{
    OfUserMessage: &anthropic.BetaManagedAgentsUserMessageEventParams{
        Content: []anthropic.BetaManagedAgentsUserMessageEventParamsContentUnion{{
            OfText: &anthropic.BetaManagedAgentsTextBlockParam{Text: "Summarize the repo README"},
        }},
    },
}}
_, err = client.Beta.Sessions.Events.Send(ctx, session.ID, anthropic.BetaSessionEventSendParams{
    Events: events,
})
```